**Inherit** is an extra option that Claude Tag's **Channels Claude can search** setting offers on a workspace's or channel's page; it takes the value from the workspace or from the **Slack** page. The most specific scope that sets a value decides: first the channel's own value, then the workspace's, then the **Slack** page's, which is **All public channels** until changed. A value on a channel or workspace replaces the inherited one in either direction. A channel set to **All public channels** therefore searches public channels across the workspace even when its workspace is set to **Only channels Claude is in**.